**`skills: "all"` and exact names in the Claude Agent SDK**

`skills: "all"` is the Claude Agent SDK setting that lets Claude invoke every skill discovered on the filesystem, and it is what to pass instead of a wildcard. The list form of the `skills` option takes exact skill names and nothing else. If one entry can't work as an exact name, `query()` rejects the list, and it does so before the session starts.

```python
from claude_agent_sdk import ClaudeAgentOptions

options = ClaudeAgentOptions(skills="all")
```